`client.beta.sessions.threads.archive`, available under that name in the Python and TypeScript SDKs, archives one thread of a Claude Managed Agents (beta) session. Threads are the per-subagent event streams found in multiagent sessions. Go developers call `client.Beta.Sessions.Threads.Archive`. The API operation is ArchiveThread, a `POST` whose path contains the session ID, the thread ID and the `/archive` suffix:

```http
POST /v1/sessions/{session_id}/threads/{thread_id}/archive
anthropic-version: 2026-10-21
anthropic-beta: managed-agents-2026-04-01
x-api-key: <key>
```